# Self-test: compliance status of self-hosted sandboxes

These questions cover Claude Managed Agents self-hosted sandboxes, where a worker process on your own infrastructure executes an agent's tool calls. ZDR stands for zero data retention.

**1. Tool execution now happens on your servers. Have the sessions become eligible for ZDR?**

No. Relocating the sandbox leaves the status at "not eligible." Tool inputs and outputs still flow to Managed Agents on Anthropic's side so that the model can receive results and decide what to do next.

**2. Does the ZDR rule have an exception?**

It has exactly one: self-hosted Managed Agents under Legacy ZDR. Note the wording. Self-hosted Managed Agents refers to running the whole service on your infrastructure, which is a different thing from self-hosting only the sandboxes.

**3. Which endpoints does that ZDR status cover?**

Three of them: `/v1/agents`, `/v1/sessions`, and `/v1/environments`.

**4. Is some part of Managed Agents eligible for HIPAA even though the rest is not?**

No. Managed Agents is not eligible for HIPAA, and that holds for every sub-feature, self-hosted sandboxes included. The same three endpoints fall under it.

**5. Does the Legacy ZDR exception carry over to HIPAA?**

No. That exception is stated for ZDR only, and the HIPAA status lists none.

**6. Is the feature out of beta on any model?**

It is not. Self-hosted sandboxes are in beta on every model, so requests need the `managed-agents-2026-04-01` beta header whichever Claude model the agent uses.